**Briefing: Anthropic's webinar on agents built with Claude Opus 4.8**

"Building Agents with Claude Opus 4.8: Live Demos with Letta and Browserbase" is a webinar from Anthropic, listed as on demand on claude.com. It offers an inside look at how two companies, Letta and Browserbase, use the model Claude Opus 4.8 to power their agentic products, meaning products built around AI agents.

**Speakers.** Three people appear:

- Charles Packer, CEO and co-founder of Letta
- Shrey Pandya, growth engineer at Browserbase
- Omeed Mariani, who works in Applied AI at Anthropic and is introduced as a member of Anthropic's technical staff

**Demonstrations.** The program includes two live product demos. Letta and Browserbase show how they have integrated Claude Opus 4.8 into their products, and Anthropic's listing says that the demos come "with real workflows and results."

**Audience.** Anthropic addresses the webinar to two groups: people who are evaluating Claude for their product and people who are already building on it. Its listing says that either group gets "practical insights from two teams pushing the frontier of what agents can do," the two teams being Letta and Browserbase.